**Q: If I set `inference_geo` to `"us"` on a Claude Managed Agents agent, the sandbox and stored data move there too, yes?**

A: No. `inference_geo` pins only where model inference runs for that agent's sessions. It does not move where data is stored or where the sandbox runs. Several conditions apply. It works on Claude 4.6 and later models only, and older models return a 400. The value `"us"` is priced at 1.1×, and leaving the setting unset uses the workspace's default geo. The value must be allowed by the workspace's `allowed_inference_geos`. In a multiagent roster, every pin must match or all must be unset. It can also be set for a single session through an `agent_with_overrides` `model` override.